**Test runner kept going after I told Claude the call was over**

*Bit confused here. I ended an async tool call on the Claude Messages API with a `failed` result, and ten minutes later my test process was still using CPU. I thought the platform would send some kind of kill signal?*

No such signal exists. With async tools, your application runs the work and keeps track of running calls, and the API knows a call's state only from what's in the conversation. A `tool_result` with `status: "failed"` tells Claude that the call has ended and does nothing more.

Ending a call early therefore takes two actions. Stop the test process in your own code, and write the `failed` result into `messages`. Anthropic's example Python async tool loop does both in its `finally` block.